**Q: Which event gives me incoming chat messages in the Zoom Video SDK for Web, and what's in the payload?**

Listen for `chat-on-message`, which fires when a chat message is received. Its payload holds five fields: `sender`, `receiver`, `message`, `timestamp` and `id`. The `sender` field is an object rather than a plain string, so the name of the person who wrote the message is read as `sender.name`. The event-handling guide in the Zoom plugin for Claude logs that name next to the text and then hands the whole payload to the app's own `addChatMessage` function:

```javascript
client.on('chat-on-message', (payload) => {
  const { sender, receiver, message, timestamp, id } = payload;

  console.log(`[${sender.name}]: ${message}`);
  addChatMessage(payload);
});
```